In the Plugins API for Claude Enterprise organizations, a customer-managed encryption key protects the content of each plugin version when the organization uses such a key. The key encrypts the version's files and five of its fields: `display_name`, `description`, `manifest_version`, `release_notes`, and `components`. A plugin version is one stored upload in a plugin's version history, listed with `GET /v1/organizations/plugins/{plugin_id}/versions`.